**Q: Self-hosted runner registers under the machine's hostname. Can I rename it?**

You can, as of Claude Code 2.1.248. The hostname is only the default label that a self-hosted runner registers with. That release added a `--client-label` option to override it:

```bash
claude self-hosted-runner --client-label <label>
```

Replace `<label>` with the name you want the runner to register under. If an environment variable suits your setup better than a command-line option, set `SELF_HOSTED_RUNNER_CLIENT_LABEL` instead, which overrides the label in the same way. With neither the option nor the variable in place, the runner keeps registering with the hostname.